**`claude_desktop_config.json`**

`claude_desktop_config.json` is the file where Claude for Desktop's Model Context Protocol (MCP) servers are configured. Its location depends on the operating system:

- macOS: `~/Library/Application Support/Claude/claude_desktop_config.json`
- Linux: `~/.config/Claude/claude_desktop_config.json`
- Windows: `$env:AppData\Claude\claude_desktop_config.json`

The file may not exist yet, and in that case it has to be created. It is edited in a text editor; with VS Code installed on macOS, this opens it:

```bash
code ~/Library/Application\ Support/Claude/claude_desktop_config.json
```